The tax-season-organizer skill in Anthropic's Small Business plugin has Claude ask one question before it calculates a quarterly estimate: "How much have you already paid in estimated taxes so far this year?" A user who doesn't know the answer can still proceed. In that case Claude notes that it will calculate total liability, and the user can subtract the payments or check with their accountant.